**Q: How many tools does the LinkSquares plugin for Claude come with? Full list, please.**

The LinkSquares plugin, which brings contract lifecycle management and contract intelligence into Claude, lists 14 tools on its Claude marketplace page. In alphabetical order, they are:

- `create_agreement`
- `download_agreement`
- `get_full_document_text`
- `legal_request_action`
- `legal_request_comment`
- `list_contract_templates`
- `list_legal_requests`
- `list_uploaded_files`
- `render_file_upload_widget`
- `search_documents_public`
- `search_results_public`
- `show_legal_request`
- `start_contract_template`
- `update_form_field`

Going by their names, the 14 tools cover agreements, contract templates, legal requests, document search and text, uploaded files, and form fields.